**A search for `greet` that finds nothing**

Yusuf is building a menu of actions for a hotel concierge agent made with the Claude Agent SDK. His code searches the session's startup information for an entry named exactly `greet` and finds none, so he suspects that his add-on is broken.

The entry is there under a longer name. His add-on is a plugin called `my-plugin`, and in the SDK's system initialization message (subtype `"init"`), plugin skills appear in `skills` with the plugin name as a prefix. The `slash_commands` list shows plugin commands with the same prefix, and it includes plugin skills too. Example values:

```text
skills:         ["my-plugin:greet"]
slash_commands: ["compact", "context", "my-plugin:custom-command", "my-plugin:greet"]
```

Yusuf changes his search to `my-plugin:greet`. He reads `message.skills` and `message.slash_commands` in TypeScript; the Python equivalents are `message.data.get("skills")` and `message.data.get("slash_commands")`.